**Building a multi-step research job where Claude reasons for a long time at each step. 5-minute or 1-hour prompt cache?**

Pick the 1-hour cache duration. On the Claude API, tasks with long thinking can outlast the 5-minute cache, so the cached content can expire before your next step gets to read it, even though the prompt hasn't changed. The 1-hour duration keeps hits across those long steps.

A longer duration solves expiry only. The thinking settings and effort level are part of the prompt, so plan as if changing the thinking type, `budget_tokens` or top-level effort between steps invalidates the whole cache. Keep those steady across the job to get the benefit of the longer duration.